Somebody in a team chat typed, "web tools don't work on AWS," and the developer of a hiking-trail app nearly cut a feature. His agent reads park closure pages and searches for trail news, and it runs on Claude Platform on AWS.

The message blurred two different platforms. In Claude Managed Agents (beta), the built-in web fetch tool (`web_fetch`) retrieves content from a URL, and the web search tool (`web_search`) searches the web. Their absence is a limitation noted for Amazon Bedrock only. Claude Platform on AWS is listed together with the Claude API, in beta with all models, and that listing carries no such limitation.

The question to ask is which AWS platform hosts the agent. On Claude Platform on AWS, the trail feature can stay as designed. On Amazon Bedrock, both tools would be missing, with AWS's Web Search Tool through Amazon Bedrock AgentCore Gateway available for search.